Hand-written HTTP code at a car rental company on Claude Enterprise sets headers, loops over pages and stitches together a list of employees' Claude caps. The developer maintaining it would like to delete most of that plumbing.

The SDKs already expose the Spend Limits API in their beta organization namespace: `client.beta.organization.spend_limits` in Python, `client.beta.organization.spendLimits` in TypeScript, and `client.Beta.Organization.SpendLimits` in Go and C#. For shell work, the `ant` CLI has `ant beta:organization:spend-limits`. Both the SDK and the CLI send the `anthropic-version` header and fetch more pages as the results are consumed.

That paging changes what `limit` means. In this Python call, which reads the Enterprise Admin API key from `ANTHROPIC_API_KEY`, 20 is the page size, and iterating over the result still reaches every member:

```python
client = anthropic.Anthropic()
effective_limits = client.beta.organization.spend_limits.effective.list(limit=20)
```